Getting a Claude Code cloud session onto your own hardware starts with a developer choosing your self-hosted environment, a Team and Enterprise public beta feature. Anthropic's control plane then queues the session for that environment. Something on your side has to claim it, clone the selected repository using git host credentials you have configured, and launch a Claude Code process on your host. The program that performs those steps is the runner.